**Support reply: "Can we use Mythos models with the advisor tool on our cloud?"**

*The question.* A developer's company has accounts on both AWS and Google Cloud. The developer is building a research pipeline with Claude's advisor tool, in which an executor model consults a higher-intelligence advisor model mid-generation. A prototype on the Claude API used Claude Mythos Preview, and the developer asks where a Mythos model can go next.

*The reply.*

Thanks for the details. The answer depends on the cloud and on the Mythos version.

Claude Platform on AWS lists no Mythos models for the advisor tool, through either the Messages API or Managed Agents. Claude Models on Google Cloud (Anthropic managed) lists three of them through the Messages API in beta: Claude Mythos 5.2, Claude Mythos 5.1 and Claude Mythos 5.

Your prototype's model is the exception. Claude Mythos Preview appears on the Claude API's Messages API list for this tool and is absent from the Google Cloud list. Every other model is common to the two lists. To keep Mythos Preview, stay on the Claude API, and to run on Google Cloud, pick one of the three numbered Mythos versions.

If Mythos is negotiable, Google Cloud also supports Claude Fable 5.2, Claude Fable 5.1 and Claude Fable 5 for the advisor tool on the Messages API in beta, along with Claude Haiku 5.5 and Claude Haiku 4.5. Those five models are on the AWS list as well.

Whichever model you choose, the tool is still in beta on the Messages API, so your requests must carry the beta header `advisor-tool-2026-03-01`, and `tools` needs an entry of type `advisor_20260301`.